**Overview: the lifecycle of a Zoom Contact Center iOS integration**

Anthropic's knowledge-work-plugins repository on GitHub contains a partner-built Zoom plugin, a Claude plugin for planning, building and debugging Zoom integrations. Its contact-center skill carries an iOS SDK lifecycle reference for the Zoom Contact Center SDK. That reference divides the work of an iOS app into five parts: context initialization, service initialization, app lifecycle bridging, the rejoin flow and cleanup.

The first part sets up a context object. The app creates a `ZoomCCContext`, configures the user name, the cache folder and optional share settings, and then sets the context on `ZoomCCInterface.sharedInstance()`.

Service initialization, the second part, begins with an item object called `ZoomCCItem`. The app builds the item and chooses a channel type for it. Four channel types are listed: `.chat`, `.video`, `.ZVA` and `.scheduledCallback`. The item is then populated with one of two values, `entryId` or `apiKey`, and the chosen channel determines which of the two applies.

Cleanup is the last of the five parts. The SDK ends engagements through methods that are specific to each service, and the Zoom plugin's reference names three of them: `endChat`, `endVideo` and `endScheduledCallback`. Service `logout` or uninitialize patterns are a further step, used when the design of the app's flow needs them.